# Four exercises on Claude model IDs in Amazon Bedrock

**1. Claude Opus 4.8 is `claude-opus-4-8` on the Claude API. What is its Amazon Bedrock model ID?**

It is `anthropic.claude-opus-4-8`. Models of the Claude 4.6 generation and later follow `anthropic.claude-{name}-{major}[-{minor}]` on Bedrock, where the brackets mark an optional part. The same pattern yields `anthropic.claude-opus-4-7`, `anthropic.claude-sonnet-5` and `anthropic.claude-opus-5`.

**2. Which of these two strings needs a `-v1` suffix added?**

```text
anthropic.claude-opus-4-6
anthropic.claude-sonnet-4-6
```

The first one does. Claude Opus 4.6 is `anthropic.claude-opus-4-6-v1`, the last Bedrock ID to have that suffix. Anthropic dropped it beginning with Claude Sonnet 4.6, so the second string is already correct.

**3. What do you pass to the `bedrock-runtime` endpoint for Claude Opus 5.5?**

That endpoint takes an inference profile ID, which is the base model ID preceded by a prefix such as `global.` or `us.`. One valid answer is `global.anthropic.claude-opus-5-5`. Prefixes are listed per model, so look up the ones for the model you intend to call.

**4. How does Claude Haiku 4.5 differ from the models above on `bedrock-runtime`?**

Claude Haiku 4.5 predates the 4.6 generation, so its ID includes a snapshot date and ends in `-v1:0`. The pattern and the resulting ID are:

```text
anthropic.claude-{name}-{major}-{minor}-{YYYYMMDD}-v1:0
anthropic.claude-haiku-4-5-20251001-v1:0
```

Calling it also requires an inference profile prefix, such as `global.` or `us.`, in front of the ID. Note the two different endings: `-v1:0` belongs to dated IDs, while the plain `-v1` appears on Claude Opus 4.6.